A developer building a plant-care advice tool has just revised the prompt, but he is no horticulturist and cannot judge whether the new answers are actually better. The Anthropic Console lets subject matter experts grade response quality on a 5-point scale, a feature Anthropic described in its July 9, 2024 announcement of prompt evaluation. The purpose is to show whether changes made to a prompt have improved the quality of responses. The developer asks a nursery manager who knows the field to score the responses from the old prompt and from the revised one. With grades from someone who understands plants, he can see whether his edit helped.